`anthropic-ai/sdk` is the Composer package name of Anthropic's PHP SDK for the Claude API. Requiring it again upgrades a project that has an old release:

```
composer require "anthropic-ai/sdk"
```

The upgrade matters for streaming, since `$client->messages->createStream` called with named parameters (`model:`, `maxTokens:`, `messages:`) requires v0.5.0 or newer. An install at v0.4.0 or earlier expects a single `$params` array and throws `Unknown named parameter $model` when it receives the named form.